A Fable limit reset from the Claude Fable 5.2 launch offers doesn't raise a plan's usage limits. They stay the same, including the cap that allows up to 50% of weekly usage limits to be spent on Fable models. The reset restores usage that was already spent: Fable usage on the weekly limit, plus the five-hour window on accounts that have one. A subscriber on an eligible paid Claude plan can therefore keep working within the existing limits and use Claude more before those limits next reset.